**Set `CLAUDE_CODE_DISABLE_ADAPTIVE_THINKING=1` on Opus 4.7 to get a fixed thinking budget. No change. Bug?**

No, that's expected. In Claude Code, this variable works on Opus 4.6 and Sonnet 4.6. On those two models, setting it to `1` disables adaptive reasoning and falls back to the fixed thinking budget controlled by `MAX_THINKING_TOKENS`.

```bash
export CLAUDE_CODE_DISABLE_ADAPTIVE_THINKING="1"
claude
```

It has no effect on Opus 4.7 and later, Sonnet 5 and later, Haiku 5.5, or Fable models, all of which always use adaptive reasoning. If you need the fixed budget through this variable, run the session on Opus 4.6 or Sonnet 4.6.